Someone who wants to create agreements, send them for signature and follow them through to completion from inside a Claude conversation can do so by connecting a plugin from the Claude marketplace. The work covers contracts, templates, electronic signatures and PDFs, all of them handled in Lumin. That plugin is named Lumin, and its listing is at claude.com/marketplace/plugins/lumin.